**Can I let Claude artifacts use connected apps but whitelist only two of them?**

No allowlist is available. On Claude Team and Enterprise plans, the control is Enable artifact connectors, and it works for the whole organization at once: you can turn it on or off, but you can't limit which apps artifacts can reach.

When it's on, users can work with artifacts that read from and write to their connected apps. The setting isn't on the Artifacts settings page. Go to Organization settings > Capabilities, look under Visuals, and turn on Enable artifact connectors.